**What `httpx2` is and who publishes it**

`httpx2` carries the HTTP traffic of the `anthropic` Python SDK 1.x, Anthropic's Python client for the Claude API. The package is a maintained fork of `httpx`, written by the original `httpx` author and published by Pydantic at `github.com/pydantic/httpx2`. Its releases are on version line 2.x. Because the name differs from `httpx` by one character, code reviewers and supply-chain scanners may treat it as a possible typosquat, meaning a lookalike package name. It is the SDK's own dependency, and one line stating this provenance belongs in the upgrade report.